**US hires and hires elsewhere in the job-post-builder offer letter template**

The offer letter template in the job-post-builder skill of Anthropic's Small Business plugin identifies three of its default clauses as US terms: at-will employment, FLSA exempt status and 401(k). Outside the US, the template says, "they are placeholders for the equivalent local terms, not defaults."

| Item | Where it appears | In the US | Outside the US |
|---|---|---|---|
| At-will employment | Employment At-Will section | A default clause | A placeholder for the local equivalent |
| FLSA status (Exempt or Non-Exempt) | Position Details table | A default term | A placeholder for the local equivalent |
| 401(k) | An example in the Benefits section | A default term | A placeholder for the local equivalent |

At-will, as the template words it, means that either party may terminate employment at any time, with or without cause or advance notice. The clause carries its own instruction to include or delete it according to jurisdiction and employment type. FLSA status is one of seven rows in Position Details, alongside position title, department, the manager's name and title, full-time or part-time employment type, start date and work location (office address, remote, or hybrid with on-site days given if applicable).

Location also enters the Conditions of Employment, where the offer depends on verifying the candidate's legal right to work in `[COUNTRY/JURISDICTION]`. The other conditions are a background check and satisfactory reference checks, each removable if not applicable, and signing the standard Confidentiality and Intellectual Property Agreement.

One warning covers every location. The template requires review by qualified legal counsel before use in any employment context, because employment law, compensation ranges, equity terms and at-will provisions vary by jurisdiction.